**`/contact_center/teams`**

`/contact_center/teams` is the teams collection in the Zoom Contact Center API. Sending GET lists teams, and sending POST creates a team. Each team also has its own path containing its `teamId`, where GET returns the team, PATCH updates it and DELETE removes it. The Zoom plugin's Contact Center inventory, generated from Zoom's API Hub OpenAPI document, pairs these requests with the operation IDs below, whose capitalization varies:

```
GET    /contact_center/teams           listTeams
POST   /contact_center/teams           CreateTeam
GET    /contact_center/teams/{teamId}  getTeamDetail
PATCH  /contact_center/teams/{teamId}  Updateateam
DELETE /contact_center/teams/{teamId}  deleteTeam
```